A board-game publisher asked its agent to playtest rule variants, and the admin page then showed helpers that nobody on the team had configured. Looking them up among the saved agents failed, because they had no ID.

These are inline agents in Claude Managed Agents (beta). When an agent writes a workflow, a program that runs many agents, the workflow can define agents of its own. The thread of such an agent has an `agent` field with `type` `inline` and neither `id` nor `version`.

An inline agent works from the system prompt that the workflow wrote for it, not from the system prompt of the session agent (the agent the session runs). Its name and description also come from the workflow, and the server assigns a name when the workflow gave none. The admin page should check for `inline` first, skip the lookup, and display the name and description from the thread.